Anthropic's directory looks for new commits on a submitted plugin's tracked branch or tag on a schedule, whichever update method the developer picks. A developer can rely on that alone by choosing **Scheduled check only**, or keep the preselected **GitHub push webhook**. The choice appears just before **Submit for review** in the developer portal, under the heading **How new versions reach the directory**.